A proxy in front of your authorization service is easy to overlook when preparing self-hosted Claude Managed Agents for 0.20.0, where the authorizer setting moves from `@v1` to `@v2`. If the proxy or the service itself, which replaces the built-in roles, performs a header check, that check has to accept both versions before the servers are upgraded. The header in question is `X-Cma-Extension-Interface`.